**Q: I put our typecheck command in `CLAUDE.md`, so Claude Code will now run it automatically and block on failures, yes?**

No. A line such as this one only tells Claude what the command is:

```markdown
- Typecheck: pnpm tsc --noEmit
```

That's worth having, because Claude needs the command to check its own work as it goes. But `CLAUDE.md` is text that the model reads and then decides how to act on, so nothing guarantees the typecheck runs on a given turn.

For enforcement, use a `Stop` hook. A hook is something you configure and Claude Code, the harness, applies instead of leaving it to the model. With a `Stop` hook, Claude Code runs the typecheck itself and sends Claude back to work when it fails.